**Claude Opus 5 in brief: limits and control**

Claude Opus 5, model ID `claude-opus-5`, was released on July 24, 2026, and described as a step-change improvement over Claude Opus 4.8. Its context window was 1M tokens, a figure that served as both default and maximum, and its output limit was 128k tokens. Anthropic named effort as the primary control for steering the model. Effort takes five values on Claude Opus 5: `low`, `medium`, `high`, `xhigh` and `max`, the last being meant for capability-critical work.